**Q: Dropping Claude Sonnet 5.5 to `medium` effort should be close to free savings on coding work, shouldn't it?**

The savings are real, but they come with a substantial loss of accuracy. Effort is a tradeoff setting that exchanges cost for intelligence. On Anthropic's internal agentic-coding benchmark of 370 repository tasks, Claude Sonnet 5.5 at `medium` scored 62.7% and cost $0.16 USD per attempt. At `high`, which is its default, the same model scored 77.8% for $0.33 USD. Going down one level gave up about 15 points and brought the cost per attempt to about 48% of the default's. Each level ran one attempt per task, with no advisor model.